**TotalVI and MultiVI in the scVI-Tools skill bundle**

The scVI-Tools skill bundle, Claude's single skill for deep learning-based single-cell analysis with scvi-tools, covers multimodal data integration through two models, each matched to a data type. TotalVI is the model for CITE-seq data. MultiVI is the model for RNA+ATAC data. Researchers running multimodal assays such as CITE-seq or multiome are among those the skill particularly serves.